After copying a colleague's GitHub workflow written for Amazon's cloud, Kwame, a research software engineer in a university astronomy group, has to adapt it to Google's. He is unsure where the choice of Claude model is written and whether the name carries over.

In Claude Code Action (`anthropics/claude-code-action`, the action that brings Claude Code to GitHub PRs and issues), the model is set with `--model` inside the `claude_args` input, and the name is provider-specific. The documentation's examples are `anthropic.claude-4-0-sonnet-20250805-v1:0` for Amazon Bedrock, `claude-4-0-sonnet@20250805` for Google Vertex AI, and `claude-sonnet-4-5` for Microsoft Foundry.

Kwame therefore replaces the Bedrock-style name as well as the provider input:

```yaml
- uses: anthropics/claude-code-action@v1
  with:
    use_vertex: "true"
    claude_args: |
      --model claude-4-0-sonnet@20250805
```